A developer writing a shopping calculator wants Claude to compare ways of stacking discounts before naming a total, and needs the exact request that allows this.

The feature is thinking in the Claude Messages API, which lets Claude work through a problem before answering. Set the `thinking` parameter to `{"type": "adaptive"}`, so that the amount of reasoning adapts to the request. With the Python SDK and `claude-opus-5-6`:

```python
client = anthropic.Anthropic()

prompt = (
    "A $120 jacket is 25% off, and I have a $15 coupon. Sales "
    "tax is 8%. Which should the store apply first for the "
    "lowest total, and what do I pay?"
)

response = client.messages.create(
    model="claude-opus-5-6",
    max_tokens=16000,
    thinking={"type": "adaptive"},
    messages=[{"role": "user", "content": prompt}],
)
```

The limit of 16000 covers reasoning and answer together, because thinking counts toward `max_tokens`. Read the result by block type, since the first block isn't always the answer.